**Q: I need a capture that really exercises my harness against preserved thinking on Claude Fable 5.2. What should I change from production settings?**

Change only what gets thinking into the assistant turns. The Claude API's preserved-thinking check verifies replayed thinking blocks against the conversation that produced them, so a capture without such blocks can't expose edits your harness makes to earlier turns.

There are two ways to get them. Drive the conversations with tasks that need reasoning, or capture them with `output_config.effort` raised. On Claude Fable 5.2 the value to use is `"max"`:

```json
"output_config": {"effort": "max"}
```

Keep everything else as production sends it, so the capture reflects your real harness. Then count the `thinking` blocks in the captured turns before replaying.